**Code review: plugin links in a GitHub README**

A pull request adds links that install plugins through the Claude Code VS Code extension. The team's marketplace lives in the GitHub repository `acme/plugins` and is named `acme-tools`. Its plugin is listed as `release-notes`. The draft contains these two URLs, pasted into ordinary paragraphs:

```text
vscode://anthropic.claude-code/install-plugin?plugin=release-notes&marketplace=acme-tools
vscode://anthropic.claude-code/install-plugin?plugin=release-notes
```

**Comment on the first URL.** `acme-tools` is the marketplace's name, and names aren't accepted in the `marketplace` parameter. That mistake is the thing to check whenever a link fails with `Invalid plugin installation URL`. Use the source, `acme/plugins`.

**Comment on the second URL.** Dropping `marketplace` doesn't point at our repository. With the parameter omitted, the extension falls back to `anthropics/claude-plugins-official`, Anthropic's official marketplace. Please delete this variant.

**Comment on `plugin`.** This part is correct in both URLs. The parameter is required, and `release-notes` matches the name in our marketplace's listing.

**Comment on the branch.** The description says readers should get the `stable` branch. Our marketplace is outside the `anthropics` GitHub organization, so it can be pinned: append `%23` and the branch or tag name to the `marketplace` value.

**Comment on formatting.** On GitHub this kind of link renders as plain text, so move it into a code block.

The revised link:

```text
vscode://anthropic.claude-code/install-plugin?plugin=release-notes&marketplace=acme/plugins%23stable
```